**How do I pull up a single release of one of our organization's Plugins through the API? And can I just ask for the newest one?**

Both cases go through the Claude API's Get Plugin Version endpoint, which is part of the Plugins API for Claude Enterprise organizations. Send `GET /v1/organizations/plugins/{plugin_id}/versions/{version}`. It retrieves one version of a Plugin by that version's ID, or the Plugin's newest version when `version` is `latest`. What comes back is a `PluginVersion` object describing that one version. Claude Platform (Claude Console) organizations and organizations with HIPAA readiness enabled cannot use this endpoint.

```
GET /v1/organizations/plugins/{plugin_id}/versions/{version}
```